**Computing the hash that an inclusion proof must match**

Checking an Access Transparency event against the Claude Compliance API's beta transparency log starts by building the entry: the schema-version byte, then the canonical JSON encoded as UTF-8. Prepend `0x00` and apply SHA-256 to get the leaf hash, `SHA-256(0x00 || entry)`. Higher in the Merkle tree, two child hashes are joined behind a different prefix, `SHA-256(0x01 || left || right)`. That `0x01` prefix marks an interior node and is separate from the entry's version byte. The scheme is the hashing defined by RFC 6962.